**Q: If one of my connected tools errors out during an enterprise-search query, the others should still come back, correct?**

Correct. The `search` skill in Anthropic's enterprise-search plugin tells Claude to note any sources that fail or return errors, and it adds: "do not let one failure block others". The searches are independent from the start, because Claude is to run all sub-queries (the per-tool versions of your question) simultaneously, without waiting for one source before searching another. For each source, it executes the translated query and captures the results with their metadata: timestamps, authors, links and source type. When some sources fail, the skill has Claude show the results from the successful ones with a note naming those it couldn't reach.